**Glossary: terms for latency work on the Claude API**

**Effort.** The Claude API setting that determines how many tokens the model spends on its work. The spending covers thinking, reply text and tool calls, and the split among the three differs from model to model. A lower level trades some capability for fewer tokens.

**Output speed.** The rate at which a model writes tokens. Lowering effort leaves this rate about where it was; a call gets shorter because there is less to write. Moving to a smaller Claude model usually does raise the rate.

**Time to first token (TTFT).** The wait before the model's first token. Smaller Claude models usually have a shorter TTFT than larger ones.

**Time to first visible output.** The wait before the user has something to read. It can part ways with TTFT: a model that thinks before producing its first output shows text later, even when its TTFT is the shorter of the two being compared.

**Calls per task.** The number of requests that an agent loop makes before it finishes. A change of effort level usually shifts this count as well as the tokens in each call, so timing a single call misses part of the effect. A change of model can shift it too.

**Seconds per completed task.** The total time for a task to finish, measured on an eval (a set of test tasks whose results are scored). This is where the other terms combine. A small model's short TTFT and high output speed can be given back if it writes several times as many tokens or takes more calls to finish.